Elena uses Claude from her terminal every day and signed in there weeks ago. A colleague sends her a sample project that shows design choices as visual cards, and she hesitates because she assumes she must first create a key and paste it into a config file.

The project is the AskUserQuestion HTML previews demo for the TypeScript Claude Agent SDK, in anthropics/claude-agent-sdk-demos. It requires Node.js 18+ and one of two forms of authentication: an Anthropic API key or an existing `claude login` session.

Since Elena has already run `claude login`, she needs no key. The SDK runs the Claude CLI, so the CLI's stored OAuth credentials work for the demo and are picked up automatically. A colleague who has never logged in can get an API key at https://console.anthropic.com/settings/keys and put it in the demo's `.env` file.